**No sandbox** is an option on the **Mode** tab of Claude Code's `/sandbox` panel. Selecting it turns Bash sandboxing off for the project you're in, meaning the folder where you started Claude Code or the git repository containing it. The option can be absent when two conditions hold together: your administrator turned on the `allowManagedDomainsOnly` setting, and you enabled sandboxing in your user settings file, `~/.claude/settings.json`.